Tokens and embeddings are the two forms that text takes after being sent to a large language model such as Claude. The text becomes a series of tokens (chunks with numerical IDs), and the tokens become embeddings (vectors of numbers), as in this illustration:

```
text:        "Hi"
token:       [ 13347 ]
embedding:   [ 0.12, -0.48, 0.91, …, 0.07 ]
```

The information in embeddings plays a large part in how the model makes sense of inputs and picks outputs.